The `anthropic` gem is Anthropic's Ruby SDK for the Claude API, and its version 2.0.0 is the first to use API version `2026-10-21`. Upgrading the gem to 2.0.0 is the Ruby form of the switch away from `2023-06-01`. Ruby code that calls a model numbered 4.6 or lower on Amazon Bedrock should keep its current gem version, because `2026-10-21` is unavailable for those models there.